A connect token in a Claude Enterprise MCP tunnel is a credential that an Owner can find by name on the tunnel's page and revoke. One tunnel can run on several clusters or hosts, and each of them has its own install of the tunnel stack. The best practice for this arrangement is one connect token per install. With separate tokens, revoking the token of one install leaves the other installs connected. For example, if a tunnel runs on two clusters and one of them is removed, an Owner can revoke that cluster's token while the remaining cluster stays connected.